**Finding decisions and open questions on a Miro board**

To learn what a retro, planning session or strategy map in Miro settled and what it left unresolved, a user can give Claude the board's URL and get back its themes, decisions and open questions. Searching is possible too, and its scope is all the boards that this user can access. Both abilities come from the Miro connector, listed on the claude.com marketplace.